**Upgrading to Claude Python SDK 0.116.0: anything to fix in my memory store calls?**

*We hardcode `betas` with `managed-agents-2026-04-01` everywhere, and we also ship Go and TypeScript clients.*

Yes, edit the `betas` value. On July 2, 2026, the SDKs began sending `agent-memory-2026-07-22` instead of `managed-agents-2026-04-01` on all memory store calls. The versions were Python 0.116.0, TypeScript 0.110.0, Go 1.56.0, Java 2.48.0, Ruby 1.55.0, PHP 0.36.0, C# 12.35.0, and CLI 1.16.0. Code that passes `betas` explicitly on memory store calls needed to replace the old value, not add a second one. In Python, the argument changes like this:

```python
# before
betas=["managed-agents-2026-04-01"]
# after
betas=["agent-memory-2026-07-22"]
```

Sending both headers to a memory store endpoint returns a `400` error. Make the same replacement in your Go and TypeScript memory store calls.